Thousands of attendees at a design conference ask the event app about sessions and rooms. Each question ships the identical program booklet to Claude, and the organizers want a smaller bill and quicker replies.

The booklet travels as a `search_result` block, the Messages API content type that lets Claude cite your material by source and title. Prompt caching works with these blocks. Marking one with `cache_control` caches it for reuse across requests, which reduces cost and latency when the same content is sent repeatedly:

```json
{
  "type": "search_result",
  "source": "https://example.com/conference/program",
  "title": "Conference Program",
  "content": [{ "type": "text", "text": "Keynote: Hall A, 9 a.m. ..." }],
  "citations": { "enabled": true },
  "cache_control": { "type": "ephemeral" }
}
```

Caching and citations coexist on the block, so answers still reference the program. The usual prompt caching requirements hold, including minimum cacheable lengths. The price of a cache read differs by model, so savings depend on which Claude model the app calls.